**Best practices in the Zoom plugin's breakout-rooms reference**

The breakout-rooms reference of the Zoom plugin for Claude (meeting-sdk skill, anthropics/knowledge-work-plugins) gives three best practices, each shown with Zoom Web SDK code:

1. **Check support before creating.** Confirm that breakout rooms, the smaller groups a host splits a meeting into, are supported, using `getBreakoutRoomOptions`.
2. **Handle user status.** Look up a user's status with `getUserStatus` before assigning that user to a room.
3. **Error handling.** Respond to a failure according to the method that failed, read from `error.method`.

The first two calls belong to `ZoomMtg.BreakoutRoom`.